**My team always wants different cuts of the portfolio numbers. I assumed the dashboard Claude made is just for me, so do I need a separate report for each person?**

No. Claude artifacts can be shared with other members of your organization. In Claude Academy's portfolio performance review workflow, the final deliverable is an interactive artifact that works as a portfolio dashboard, and because it is interactive, stakeholders can explore the data themselves without multiple static reports. The example prompt supports that exploration with this line:

```
Include drill-down capability for each holding to see detailed performance metrics.
```

A colleague interested in one position can open its detail, while another reads the portfolio summary.